The `build` skill is one of four skills in Automation Anywhere Code, a plugin listed in the Claude marketplace. It builds Automation Anywhere solutions, taking either a plain-language description or a design document (PDD or SDD) as input. According to the listing, the skill works directly in Control Room and does so through the Control Room API.